**Q: I assumed async tools change when my Claude Managed Agents client should exit its stream loop. Do I throw out my old idle check?**

Keep it. The idle-break gate, the rule that decides whether an idle event ends your read loop, is the same with async tools. When the session goes idle with `requires_action`, keep reading the stream. At any other idle, stop.

What async tools do change is when you answer tool calls. The session stays `running` while anything else can continue, so a `session.status_idle` event might never come for a call waiting on you. Use tool-use events as the trigger for answering calls, and use the idle check to decide when to stop reading.